# Attendee and Assistant Compared: Two Ways into a Zoom Breakout Room

Two roles in the Zoom Windows Meeting SDK can move a user into and out of a breakout room, and their methods are easy to confuse. The comparison below follows the breakout rooms example in the Zoom plugin for Claude.

| | Attendee | Assistant |
|---|---|---|
| Interface | `IBOAttendee` | `IBOAssistant` |
| Who holds it | A regular participant | Typically co-hosts, according to the example |
| Which room | The assigned room | Any breakout room |
| Join | `JoinBo()` | `JoinBO(roomId)` |
| Leave | `LeaveBo()` | `LeaveBO()` |

**Arguments.** An attendee passes nothing when joining and goes to the assigned room, whose name `GetBoName()` supplies. An assistant may enter any room and names it with a room ID.

**Casing.** The attendee methods are spelled with "Bo" and the assistant methods with "BO".

**Return values.** All four join and leave methods in the example return a bool that indicates success.

**Checks before leaving.** In the example, an attendee's exit is guarded by `IsCanReturnMainSession()`, because a host is able to turn off the return to the main session. When that check is false, the example prints a message and never calls `LeaveBo()`. The example's assistant function only confirms that the pointer is non-null before leaving the current room:

```cpp
void LeaveCurrentRoom(IBOAssistant* assistant) {
    if (!assistant) return;
    
    bool success = assistant->LeaveBO();
    std::cout << "[BO] Leave room: " << (success ? "OK" : "FAILED") << std::endl;
}
```